`get_rounds_of_funding_info_from_transaction_ids` supplies detailed round information in the S&P Global funding-digest skill. The skill first gathers the `transaction_id` values from successful funding-round results and then enriches them:

```
get_rounds_of_funding_info_from_transaction_ids(
    transaction_ids=[all_funding_ids]
)
```

All of the IDs go into a single call, or a small number of calls, rather than one call per transaction. The reason the skill gives is that the tool handles batches efficiently.